Some conversations with Claude touch on difficult or personal subjects, and a usage summary could otherwise put those at the top or attach numbers to them. Claude's monthly recap (the Reflect page, on Free, Pro, Max and Ultra plans with memory turned on) is built to avoid both. By design, a sensitive or distress-related subject does not open the recap and is not listed with a count or a percentage, and support resources accompany the recap when that is appropriate.